**Q: What permission do I request for Linked billing on Claude Platform, and will I get a refresh token automatically?**

Request the OAuth scope `billing:attribution` in your pushed authorization request to `auth.claude.com`. A refresh token is something you ask for separately, by adding `offline_access` to the same string:

```json
"scope": "billing:attribution offline_access"
```

That longer scope needs **Offline access** turned on for your app, so enable the setting first. Whether you need a refresh token at all depends on how your back end bills, so settle that question before choosing between the two scope strings. Linked billing belongs to Claude Platform OAuth, a beta service whose parameters and behavior can change.